# Decision guide: several people, one computer, Claude Desktop

Use this guide when members of an organization managed through the Enterprise Admin Console run Claude Desktop on the same machine. The deciding fact is how the app files conversation history: by computer login and organization, without regard to which Claude account is signed in.

## Can each person have their own computer login?

**Yes: do that.** It's the recommended setup, because the computer login is what separates one member's history from another's.

**No: share the login, and ask everyone to log out.** Each person chooses **Log out** from the account menu at the end of their turn. The next person then signs in with their own Claude account. This settles whose account is in use, but it doesn't separate conversations.

| Setup | Do members see each other's conversations? |
| - | - |
| One computer login per person | No, history is kept per login |
| Shared login, same organization, everyone uses **Log out** | Yes |
| Shared login, same organization, nobody logs out | Yes |

## What leaving the account removes

Two kinds of local data behave differently:

* **Conversation history** stays on the device. **Log out** doesn't delete it.
* **The configuration copy** is deleted when a user signs out of Claude Desktop. From version 2.7032.0, this is a copy of part of the last configuration downloaded from the admin console, which the app applies at the next launch before the current configuration has downloaded.